A museum's social media intern is told that a post was "seen 10,000 times" by "6,000 people" and is unsure which number to divide by when working out how well it did.

The `performance-report` skill in Anthropic's marketing plugin, published in the knowledge-work-plugins repository, settles it. Impressions are the number of times content was displayed, here 10,000. Reach is the number of unique users who saw it, here 6,000.

Engagement rate is (likes + comments + shares) / reach, and it shows content resonance. Share/repost rate is shares / reach, and it shows content virality and advocacy. Click-through rate uses the other denominator: link clicks / impressions, a measure of how effectively the post drives traffic. With 300 likes, comments and shares combined, the intern's engagement rate is 300 / 6,000, or 5%. With 100 link clicks, click-through rate is 1%.